**Worked example: reviewing a contract with the Rocket Lawyer plugin for Claude**

Suppose a user has received a contract to sign and wants it checked first. This walkthrough shows how that could go with the Rocket Lawyer plugin from the Claude marketplace, using the capabilities its listing describes.

**Step 1: Get an account in place.** The plugin does not work without a Rocket Lawyer account. The user in this example has none, so they create one from inside Claude. The account is free to start. A user who was already a Rocket Lawyer member would link the existing membership instead.

**Step 2: Upload the contract.** The user uploads the document and asks Claude to flag anything that looks risky. A request might read, "Here is the contract I was sent. Please flag anything in it that looks risky."

**Step 3: Decide on a second opinion.** After reading what Claude flagged, the user chooses whether to involve an attorney. If they want an attorney's second opinion, the listing says Claude can escalate straight to "that same attorney", meaning the Rocket Lawyer attorney the user is matched with.

**Step 4: Book time.** The user wants to talk the contract through, so they book time directly with Rocket Lawyer's network of attorneys. Booking happens without leaving the Claude chat. This step is not limited to contract reviews: a user who had begun with a legal question instead of a document could book time in the same way.